**`query()` in the Claude Agent SDK (TypeScript)**

`query()` is the function at the center of the Claude Agent SDK's basic TypeScript pattern. It is imported from `@anthropic-ai/claude-agent-sdk` and takes one object with a `prompt` string and an `options` object for configuration. The return value is an async iterable of messages, so the calling code reads it with a `for await` loop and handles each message in turn.

```typescript
import { query } from '@anthropic-ai/claude-agent-sdk';

const q = query({
  prompt: 'Your prompt here',
  options: { /* configuration */ }
});

for await (const message of q) {
  // Process messages
}
```